# Lab notebook: first Managed Agents session from the terminal

**Goal.** Start a Claude Managed Agents session (beta `managed-agents-2026-04-01`) with cURL. An environment, `env_abc123`, exists already, and `HEADERS` is a bash array holding the common `-H` options.

**Entry 1.** I began drafting the session request and found that I had nothing to put in `agent`. A session can only point at an existing agent, which makes agent creation the required first step.

**Entry 2.** Three fields make up my agent: a `name`, a `model` and a `tools` array with the agent toolset in it.

```bash
curl -X POST https://api.anthropic.com/v1/agents "${HEADERS[@]}" -d '{
  "name": "Lab Helper",
  "model": "claude-opus-5-6",
  "tools": [{
    "type": "agent_toolset_20260401",
    "default_config": { "permission_policy": { "type": "auto" } },
    "configs": [
      { "name": "web_fetch", "enabled": false },
      { "name": "web_search", "enabled": false }
    ]
  }]
}'
```

The response carried the ID `agent_abc123`. With the `auto` policy a tool call can pause for my approval. I will be watching this run, but an unattended one would answer `deny`, and no run should `allow` every pause.

**Entry 3.** The agent ID went into the session body.

```bash
curl -X POST https://api.anthropic.com/v1/sessions "${HEADERS[@]}" -d '{
  "agent": { "type": "agent", "id": "agent_abc123", "version": 1 },
  "environment_id": "env_abc123",
  "async_tools": { "type": "enabled" }
}'
```

Back came `{"id": "sesn_abc123", ...}`.

**Entry 4.** To see the trace, I assembled `https://platform.claude.com/workspaces/default/agents/sessions/sesn_abc123`. The segment after `workspaces/` is `default` because my key lives in the Default workspace. A colleague whose key is in another workspace has to substitute that workspace's ID.